**Q: I assumed Claude Code's first-byte deadline catches any stall in a stream and runs independently of `API_TIMEOUT_MS`. Right?**

Both assumptions are off. The first-byte deadline is the wait for response headers on a streaming request, and `API_TIMEOUT_MS` caps it: neither the first attempt nor the retry waits longer than one second less than a positive `API_TIMEOUT_MS`. A positive `API_TIMEOUT_MS` under 11 seconds turns the deadline off entirely.

The deadline also covers only the period before headers arrive. Claude Code's byte-level watchdog starts once the headers are in, so a response that begins and then stops sending bytes follows the stalled-stream rules instead of this deadline.